**Our old federation rule never required the service account to belong to the workspace. If I switch it to apply to all workspaces, does that stay true?**

It changes. In the Claude API, a rule carrying only the legacy `workspace_id` binding does not enforce workspace membership, which explains what you've seen. Rules enabled through `workspace_ids` or `applies_to_all_workspaces` do: the target service account must be a member of the workspace that the minted token is scoped to. The default workspace is the easy case, since the service account is implicitly a member there. Before you set `applies_to_all_workspaces` to true on the Update Federation Rule endpoint, check that the service account belongs to each other workspace where callers will request tokens.